A fallback attempt in the Claude API's beta Messages API can differ from the original `/v1/messages` request in four parameters: `max_tokens`, `thinking`, `output_config` and `speed`. Each override lasts for that single attempt, and validation treats it as though the request had been sent to the substitute model. The substitute is named in the required `model` field, and keys beyond these five are rejected at parse time. The object that holds them is `BetaFallbackParam`, an entry in the `fallbacks` chain.